**Q: My Remote Control session's title changed by itself after my first message. Also, if I rename it on my phone, does my laptop ever find out?**

Both behaviors are built into Claude Code. Remote Control makes a session on your machine available at claude.ai/code and in the Claude app, and if you gave that session no explicit name, Claude Code updates the title to reflect your prompt once you send one. You can set an explicit name up front, for example:

```bash
claude --remote-control "My Project"
```

As for renaming, your laptop does pick it up. When you rename the session from claude.ai or the Claude app, Claude Code also changes the local title that appears in `claude --resume`.